The infrastructure scripts at a concert-lighting rental firm already create one AWS KMS key per environment. The developer adding a Claude-based inventory assistant wants its production workspace to use the firm's own key too, set up in the same script.

Claude Platform calls this a customer-managed encryption key (CMEK), and the Admin API handles it as an external key in three steps: register, validate, attach. In the Python SDK (releases from August 26, 2026 on):

```python
key = client.beta.organization.external_keys.create(
    display_name="prod-key", geo="us",
    provider_config={"type": "aws", "kms_arn": "arn:aws:kms:..."},
)
client.beta.organization.external_keys.validate(key.id)
client.beta.organization.workspaces.update("wrkspc_...", external_key_id=key.id)
```

Registration takes the key's KMS ARN and returns `key.id`, which the next two calls use. Attaching is an update on the workspace through `external_key_id`. One exception applies: on Claude Platform on AWS, the client differs and there is no validate step, so this script does not carry over there unchanged.